**Code review: cost tracking for the Claude API code execution tool**

This Python helper takes the `usage` object of a Claude API response, parsed into a dictionary, and decides whether code execution was billable:

```python
def code_execution_billed(usage: dict) -> bool:
    server = usage.get("server_tool_use", {})
    return server.get("code_execution_requests", 0) > 0
```

The field path is right: code execution usage is reported at `usage.server_tool_use.code_execution_requests`. The conclusion drawn from it is wrong in several situations.

**Comment 1: a call is not always a charge.** When the request also contains `web_search_20260209` or `web_fetch_20260209`, or a later version of either, code execution calls cost nothing beyond standard input and output tokens. The helper needs to know which tools the request included.

**Comment 2: no call does not mean no billed time.** Without those web tools, a request that includes files is billed execution time even if the tool goes uncalled. The reason is that the files get preloaded onto the container. The helper returns `False` here and misses that time.

**Comment 3: the billing unit is time.** Used without web search or web fetch, code execution is billed by execution time, apart from tokens, and the minimum is 5 minutes. A count of requests does not give a dollar amount.

**Comment 4: the allowance belongs to the organization.** Every organization receives 1,550 free hours each month. Only usage past that is charged, at $0.05 USD per hour, per container, so a single response cannot show whether the allowance is used up.

Suggested change: rename the function to `code_execution_called`, and estimate cost elsewhere from the request's tools, its files and monthly hours.